Import parsing in Claude Code's CLAUDE.md files skips Markdown code spans and fenced code blocks. An `@` path inside backticks therefore stays literal text, while the same path outside backticks imports the file into context. In this example, the first line only mentions the file and the second imports it:

```text
`@README.md`
@README.md
```